**Anthropic.Bedrock 0.7.0: authentication features**

Version 0.7.0 of the Anthropic C# SDK's Anthropic.Bedrock package came out on 2026-05-05 and added three things to the client: Workload Identity Federation, interactive OAuth and auth profiles. All three were listed as one client feature. Version 0.8.0, with further Managed Agents support, followed the next day, on 2026-05-06.